Claude Sonnet 5.5 runs adaptive thinking by default on the Claude API, and its effort setting defaults to `high`, with recalibrated levels. It succeeded Claude Sonnet 5 at the same $2 input and $10 output per million tokens; the exception is cache reads, priced at $0.10 per million tokens. The tokenizer is the one Claude Sonnet 5 uses, the context window is 1M and max output is 128K. It is the previous Sonnet and is still served.